**Layout of the job-post-builder offer letter?**

The offer letter template in the job-post-builder skill of Anthropic's Small Business plugin begins with the company letterhead or logo, the date, the candidate's name and address, and a greeting by first name. An opening paragraph offers the job. Six headed sections then follow in this order:

1. Position Details
2. Compensation
3. Benefits
4. Conditions of Employment
5. Employment At-Will
6. Acceptance

After Acceptance comes the hiring manager's sign-off, with name, title, company name and date. The letter ends with a block in which the candidate accepts the offer, with lines for a signature, the date and the printed full name. Benefits and Employment At-Will can be deleted when they do not apply.